Right now my agent resends the identical request whenever `stop_reason` isn't `tool_use`. Fine?

One blanket retry is wrong, because each stop reason calls for its own action. When a Claude API tool uses `eager_input_streaming: true`, any stop besides `tool_use` may have cut the tool's input short, so run no tools in any of these cases. Then branch:

- On `max_tokens`, retry with a higher `max_tokens` value.
- On `model_context_window_exceeded`, shorten the conversation.
- On `refusal`, stop.
- On `schema_enforcement_failed`, stop as well.
- On `pause_turn`, continue the turn without running any tools.

Don't expect parsing to warn you here: a truncated input usually parses as a valid partial object, which is why the stop reason has to gate tool execution.